**Choosing inline mode or file mode for raw API responses in Claude Code telemetry**

Claude Code's OpenTelemetry export can record what the Messages API sent back. The event that does this, `claude_code.api_response_body`, covers successful responses and is logged only when the environment variable `OTEL_LOG_RAW_API_BODIES` is set. The variable's value selects one of two modes.

Pick inline mode if you want the response inside the event itself:

```bash
export OTEL_LOG_RAW_API_BODIES=1
```

The event then has a `body` attribute holding the response as serialized JSON, including its id, content blocks, usage and stop reason. Extended-thinking content is redacted. The cost of this mode is size: `body` is cut at the content limit, which is 60 KB by default, and a cut body is flagged with `body_truncated` set to `"true"`.

Pick file mode if you need responses in full length:

```bash
export OTEL_LOG_RAW_API_BODIES=file:/tmp/claude-bodies
```

Here the event has no `body`. It carries `body_ref`, an absolute path to `<dir>/<request_id>.response.json`, and that file holds the untruncated body. The `body_truncated` attribute never appears in this mode.

File mode is also the right choice when you start from a message in a transcript and want the files behind it. On Claude Code v2.1.274 or later, `<dir>/index.jsonl` gains one JSON line for each response that Claude Code logs, and the line's fields include `message_uuid`, `request_file` and `response_file`.

Both modes report `body_length`, the length before any truncation, but in different units. File mode counts UTF-8 bytes, while inline mode counts UTF-16 code units, so account for the unit before comparing figures across the two modes.